For months, Rafael has kept his own summarizing routine inside a long-running code-migration agent. It counts tokens, calls Claude for a summary and splices the result into the message list, and he is tired of maintaining it.

The Claude API does this natively. Compaction is available as the `compact_20260112` context edit, which replaces the earlier conversation with a summary so the agent can continue. It is in beta under `compact-2026-01-12`, and the Python arguments look like this:

```python
betas=["compact-2026-01-12"],
context_management={
    "edits": [
        {
            "type": "compact_20260112",
            "trigger": {"type": "input_tokens", "value": 180_000},
        }
    ]
},
```

Compared with a home-made routine, the native version triggers automatically at a token threshold, returns a typed content block and handles tool-use pairing. It covers all context growth, including reasoning text and user back-and-forth. It still costs inference, and the summary may drop specific numbers or exact phrasing.